Forty minutes into a discussion with Claude Code about a checkout bug, Amara realizes the fix belongs in the payments repository. Her habit is to quit, relaunch there, and explain everything again. The `/cd <path>` command avoids that:

```
/cd ../payments
```

Running it moves the session to a different primary working directory, the main folder whose files Claude has access to. This differs from `/add-dir`, which adds a directory alongside the current one. Claude Code keeps the conversation, loads the new directory's `CLAUDE.md`, and prompts Amara to trust the workspace if she hasn't worked in it before. Declining that prompt leaves the session where it is.

When she returns later, she runs `--resume` from the payments directory, and Claude Code finds the moved session there.